An organization may already run tooling that fetches bearer tokens accepted by Google Cloud's Agent Platform (formerly Vertex AI). Claude Desktop on 3P can reuse that tooling: an executable installed on each device prints the token, and the app attaches it as the bearer token to every inference request. Per-user attribution in Cloud Audit Logs is not guaranteed, since it follows from whatever credential the executable obtains. This approach is the credential helper, and its configuration key is `inferenceCredentialHelper`.